A platform engineer has developers signing in to Claude Code through Claude apps gateway on AWS, and she wants their usage data in the same dashboards as everything else. Her first idea was a script on every laptop. The gateway can relay that data instead. Claude Code emits OpenTelemetry (OTLP) metrics, logs, and traces, and the gateway's `telemetry.forward_to` setting, used together with `listen.public_url`, names where they go.

In the example AWS deployment, she points `telemetry.forward_to` at an OpenTelemetry collector, such as the AWS Distro for OpenTelemetry (ADOT) collector. The collector runs as a separate internal service reachable over `https://`. From there she exports to Amazon CloudWatch, Amazon Managed Service for Prometheus, or any OTLP backend. A destination receives only metrics by default. Setting `telemetry.forward_to` turns client telemetry on for connected developers, and each interactive client shows a security approval dialog for the pushed settings.